**Worked example: a research agent with local search results and confirmed writes**

A developer manages a Claude Managed Agents agent through the `anthropic_beta_agent` resource of the Anthropic Terraform provider. The agent uses `agent_toolset_20260401`, and the developer wants two adjustments: web search results localized for users around Los Angeles, and a confirmation step for calls to the `write` tool.

The first adjustment belongs in `tools.agent_toolset_20260401.configs.web_search.user_location`, which gives an approximate user location for localizing search results. All four of its fields are optional strings, and the developer fills in each one.

```terraform
user_location = {
  city     = "Los Angeles"
  region   = "California"
  country  = "US"
  timezone = "America/Los_Angeles"
}
```

Here `city` is a city name and `region` is a region or state name. The `country` value is a two-letter ISO 3166-1 code in uppercase, and `timezone` is an IANA timezone identifier.

For the second adjustment the developer starts from the toolset's default. The `permission_policy` in `default_config` determines whether tool calls are auto-approved or require confirmation, and it defaults to `always_allow`. The developer leaves that default alone and sets a policy on the single tool, inside `tools.agent_toolset_20260401.configs.write`.

```terraform
enabled           = true
permission_policy = { always_ask = {} }
```

These two lines cover everything the `write` configuration accepts, and both are optional. The Boolean `enabled` makes the tool available to Claude and overrides the `default_config` setting, so `false` in that position would switch `write` off even while tools are enabled by default.